Developers at Priyanka's media company say their Claude Code cloud sessions are "stuck waiting." As platform lead, she needs to tell apart work that is ready to start, work that is pausing between attempts, and work that won't start by itself.

The orchestrator of a Claude Code self-hosted environment, in public beta on Team and Enterprise plans, starts runners as sessions queue, and it reports three Prometheus gauges that match those states:

- `claude_code_self_hosted_orchestrator_queue_pending_sessions` is the number of spawn requests, meaning requests to start a runner, that are claimable right now.
- `claude_code_self_hosted_orchestrator_queue_backing_off_sessions` is the number of spawn requests in retry backoff after a retryable hook failure.
- `claude_code_self_hosted_orchestrator_queue_circuit_broken_sessions` is the number of sessions blocked from spawning, and it deserves an alert whenever it is above zero.

She can scrape all three from `/metrics` on the orchestrator's `--health-port`, which defaults to 8080.